**Q: I'm upgrading the Anthropic Python SDK to 1.0. We pass in our own HTTP client, and our tests use a mocking library that patches `httpx`. What should I expect?**

Both need attention. Version 1.0, released August 20, 2026, moves the SDK's HTTP layer from `httpx` to `httpx2`, a maintained, API-compatible fork.

First, build your custom `http_client`, `Timeout`, and transport objects from `httpx2`. If you use the SDK's `DefaultHttpxClient` helpers, those are unchanged.

Second, because your mocking library patches `httpx` and the SDK now uses the fork, call `httpx2.alias_httpx()` at startup:

```python
import httpx2

httpx2.alias_httpx()
```

The same call applies if you rely on a tracing library that patches `httpx`, so check your production instrumentation as well as your test suite.